# The `anthropic_beta_bedrock_memories` Data Source: An Overview

The Anthropic Terraform provider manages an Anthropic organization and its Claude Managed Agents resources as code. Its official source address is `anthropics/anthropic`, and it is in public beta, so breaking changes may require updates to a configuration. One of its data sources, `anthropic_beta_bedrock_memories`, lists the memories held in a memory store.

A single argument is required. `memory_store_id` names the store to list from and takes an ID of the form `memstore_...`. The smallest valid block therefore contains one line:

```hcl
data "anthropic_beta_bedrock_memories" "all" {
  memory_store_id = "memstore_..."
}
```

Five further arguments are optional: `betas`, `depth`, `max_items`, `path_prefix` and `view`. Of these, `max_items` caps the number of items fetched. A block like the one above, which leaves it unset, fetches all items, and a value of 0 has the same effect. The `betas` argument is a list of strings placed in the `anthropic-beta` header. Those values are added to `managed-agents-2026-04-01`, which is always sent, and to the `betas` configured on the provider itself.

Results arrive in `items`, a read-only attribute list. Every entry in it exposes the same ten read-only fields: `content`, `content_sha256`, `content_size_bytes`, `created_at`, `id`, `memory_store_id`, `memory_version_id`, `path`, `type` and `updated_at`. The `type` field has two available values, `memory` and `memory_prefix`, so a configuration that reads the list can tell the two kinds of entry apart.